**How to shorten a slow eval pass for a Claude-powered app**

Iterating on eval results is practical only when a full pass over the test cases takes minutes. If yours takes hours, work through these changes to the runner, the script that executes and grades each case.

1. **Run cases concurrently, with a bound.** Limit in-flight requests with something like Python's `asyncio.Semaphore`, and set the limit near your account's rate limit.

2. **Prepare for rate-limit errors.** Respond to 429 and overloaded errors by backing off with jitter, which randomizes the wait, and by capping attempts. Retrying with no delay multiplies cost invisibly under rate limits, and one passing 429 can end up tearing down the whole batch.

3. **Put a hard ceiling on each case's total time.** An inactivity timer is not enough. A hung streaming connection can keep emitting keepalives indefinitely, so it never looks idle and the timer never fires. A wall-clock ceiling that ignores stream liveness is the only reliable way to get that concurrency slot back.

4. **Leave the runner in its existing form.** None of these changes calls for a new framework. The runner should stay simple and follow the repository's conventions: where a `scripts/` directory holds Click CLIs, it is one more Click CLI, and where everything is pytest, it is a pytest test.

Steps 1 and 3 depend on each other. With a bounded number of slots, every hung stream holds one of them, and only the ceiling on total case time releases it for the next case.